**A subtask that never wraps up still returns a string**

Consider a delegated subtask that keeps issuing bash commands and never files a report. In Anthropic's orchestration mode example for the Claude API (Python), its request budget eventually runs out, and the caller gets the text "(subagent hit the turn limit before finishing)" with no error to catch. The budget is `MAX_SUBAGENT_TURNS` requests, and the only tools on offer along the way are bash and `report_findings`. The function running this nested agent loop, once per workflow subtask, is `run_subagent`:

```python
def run_subagent(model: str, prompt: str) -> str:
    ...
    return "(subagent hit the turn limit before finishing)"
```